**Picking the model behind auto mode's classifier requests**

Fatima leads a backend team that runs Claude Code in auto mode. Reviewing traffic, she sees classifier requests alongside the ordinary conversation requests, and she wants to name the model that handles them.

`CLAUDE_CODE_AUTO_MODE_MODEL` is the environment variable for that choice. It sets the model for the classifier requests that Claude Code sends in auto mode, and it takes a full model ID such as `claude-sonnet-4-6`.

```json
{
  "env": {
    "CLAUDE_CODE_AUTO_MODE_MODEL": "claude-sonnet-4-6"
  }
}
```

Placed under `env` in a `settings.json` file, the value applies every time `claude` runs. Two limits apply. The variable requires Claude Code v2.1.302 or later, and there are cases where Claude Code ignores it, so setting it doesn't guarantee that every classifier request uses the named model.